**My understanding is that the Anthropic provider's RBAC group resource shows me a group's roles but can't assign them. Have I got that right?**

Yes, that is correct. On the `anthropic_beta_rbac_group` resource of the Anthropic Terraform provider, `role_ids` is a List of String containing the RBAC Role IDs attached to the group, and it is a read-only attribute. The reason is that role attachment is managed in the admin settings and is read-only on this API.

In practice, the resource lets Terraform manage the group and report which roles it carries, while attaching a role to the group is done in the admin settings. The resource's only settable arguments are `name` and `deletion_protection`.